The plugin-dev plugin's skill-development skill includes a planning example specific to Claude Code plugins: building a hooks skill. Its analysis finds that developers repeatedly need to validate hooks.json and test hook scripts. Two utilities would therefore be helpful, `scripts/validate-hook-schema.sh` and `scripts/test-hook.sh`. It adds `references/patterns.md` to hold detailed hook patterns, which avoids bloating SKILL.md, the skill's required main file.